Data residency has a common core of fourteen models supported on every platform that lists the feature: the Claude API, Claude Platform on AWS and Claude Models on Google Cloud (Anthropic managed). They are Claude Fable 5.2, Fable 5.1 and Fable 5; Claude Opus 5.6, Opus 5.5, Opus 5, Opus 4.8, Opus 4.7 and Opus 4.6; Claude Sonnet 5.6, Sonnet 5.5, Sonnet 5 and Sonnet 4.6; and Claude Haiku 5.5. With these models, `inference_geo` controls where inference runs. The Google Cloud platform lists only the Messages API.